# Decision Guide: Gaps and Adjustments in a Schwab Read

Anthropic's Claude for Financial Advisors plugin has rules for reading the custodian Schwab. Several cover cases where the data is missing, refused or split. Each case below gives the response the rules require of Claude.

**The cost-basis tools return `401 Unauthorized`, but other tools answer.** This can happen with the unrealized gain, tax lot, realized gain and cost-basis preference tools when the advisor's login isn't entitled to cost-basis data. Treat the response as the tool's error and quote it. Mark the gain, lot, holding-period and cost-basis fields as not available. Do not derive a gain, a cost or a holding period from transactions or positions.

**A field asks for a beneficiary.** The rules state that Schwab reports none. Every such field gets this text: "— not available (Schwab doesn't report account beneficiaries)". A name found on a money-movement instruction cannot fill the gap, because it belongs to that instruction's payee.

**An account appears under `invalidAccounts`.** Tools that take several accounts use this list for the ones they couldn't read. Identify each by its masked number in `notes`. Another account's data never goes into its fields.

**A list arrives in pages.** Read all of them before using the list for a field. A page that couldn't be read is reported in `notes`.

**One security shows up in several rows.** Schwab gives a row for each way the security is held, for example Cash and Margin. Merge them into one holding by summing quantities, market values and percentages, and list the merged holdings in `notes`.